Each thing the browser needs from a Claude Managed Agents session has its own route in Anthropic's assistant-ui quickstart. Following live events uses SSE at `/api/sessions/{id}/stream`, which is opened first. Sending a `user.message` goes to `/api/sessions/{id}/messages`, and answering an approval with `user.tool_confirmation` goes to `/api/sessions/{id}/confirm`. Uploading a file, done with the Files API and `resources.add`, uses `/api/sessions/{id}/files`. Replaying an old chat reads `/api/sessions/{id}/events`, while listing, creating and archiving sessions against `/v1/sessions` happens at `/api/sessions`.